A backend engineer named Tobias has finished his first Claude Code slash command and doesn't know where checking should begin: with the file, its settings, or by trying it out.

The `testing-strategies.md` reference in the command-development skill (plugin-dev plugin, Anthropic's claude-plugins-official repository) sorts testing into numbered levels. Level 1 is syntax and structure validation: YAML frontmatter syntax, Markdown format, file location and naming. Level 2 is frontmatter field validation, covering the settings in the block between `---` markers at the top of the file. Level 3 is manual command invocation inside Claude Code. Level 4 is argument testing.

Following that numbering, Tobias inspects the file from a shell for the first two levels, and then starts Claude Code and runs the command for the third and fourth. Further levels follow these four, starting with file reference testing.